**Q: If I give Claude Duet a job and then shut my laptop, the work stops, doesn't it?**

It keeps going. Claude Duet, Anthropic's proactive agent app designed around Claude Opus 5.5, has a virtual machine with a browser of its own, so neither your laptop nor your phone has to stay on. You can describe the task in a short message. Claude Duet then figures out which apps it needs and which steps to follow, and it carries them out in the background. When the task is finished, or when it reaches a point that needs your review, you get a notification.